An amateur astronomy club's telescope scheduler mixes Python scripts with plain-text target lists, and Claude edits both kinds. A volunteer wants a quick check after each edit, one that catches a broken script before nightfall and doesn't crash on other files.

With Claude's text editor tool (`str_replace_based_edit_tool`), verification is written by the application. This Python helper parses scripts for syntax errors:

```python
import ast

def verify_changes(file_path):
    try:
        if file_path.endswith(".py"):
            with open(file_path, "rb") as f:
                ast.parse(f.read(), file_path)
            return "Syntax check passed"
        return "No checks defined for this file type"
    except (OSError, SyntaxError, ValueError) as e:
        return f"Verification failed: {e}"
```

A `.py` file is read in binary mode (`"rb"`) and handed to `ast.parse`, and success returns "Syntax check passed". A target list gets "No checks defined for this file type". An `OSError`, `SyntaxError` or `ValueError` turns into a "Verification failed" string that includes the exception.